Three long, unlabeled identifiers arrived in a chat message to Sofia, an operations analyst at an online retailer, with a request to look up one line of Claude agent work on Amazon Bedrock. She has to work out which string goes where in the URL.

The example response of Get Session Thread (Amazon Bedrock), the Claude API's beta Managed Agents endpoint for retrieving one execution thread of a session, offers a guide. In that example the thread ID starts with `sthr_`, the session ID starts with `sesn_` and the agent ID starts with `agent_`:

```
thread:  sthr_011CZkZVWa6oJjw1rgXZpnBt
session: sesn_011CZkZAtmR3yMPDzynEDxu7
agent:   agent_011CZkYqphY8vELVzwCUpqiQ
```

Sofia's strings show the same prefixes. In `GET /anthropic/v1/sessions/{session_id}/threads/{thread_id}`, she puts the `sesn_` value in `session_id` and the `sthr_` value in `thread_id`. The agent ID has no place in this path; the example shows it in the response as `agent.id`.